An IT administrator is asked to approve a connection between an AI assistant and the company's desk system. Her question is simple: could an employee use the assistant to reserve seats or rearrange floors in ways the employee isn't otherwise allowed to?

The Robin (Workplace) listing in the Claude marketplace, which connects Claude to the Robin workplace platform, speaks to this directly. It states: "Claude acts as the signed-in user, within their Robin permissions and your organization's booking policies."

Two limits therefore apply, according to the listing. One is the individual's own Robin permissions, and the other is the organization's booking policies. Specific features carry matching conditions. Booking a desk for a colleague requires delegate permission, and stack planning and scenario planning are for workplace teams with Robin's planning permissions.